**The Tool Calls field**

Tool Calls is a field in each task entry of the report produced by the Claude Cookbook "Tool evaluation" Python notebook (September 10, 2025). Its value is a JSON object whose keys are tool names. Under each name, `count` gives the number of times the agent called that tool, and `durations` is a list holding one timing per call. The sphere surface-area task in the sample report has this shape, with the seven timings abbreviated:

```
{"calculator": {"count": 7, "durations": [...]}}
```